A developer at a catering company finds an odd formatting preference in her agent's saved notes. Many sessions run each day, and she has been guessing from timestamps which one wrote the note.

The beta Retrieve a Memory Version endpoint of the Claude API on Amazon Bedrock returns a memory version, an entry in a memory's history that records one change and who made it. Its `created_by` field is where she should look. In Anthropic's example response, it reads:

```json
"created_by": {
  "session_id": "sesn_011CZkZAtmR3yMPDzynEDxu7",
  "session_thread_id": "sthr_011CZkZVWa6oJjw1rgXZpnBt",
  "tool_use_id": "sevt_011CZkZHLu7fYzm1hXNPeRjv",
  "type": "session_actor"
}
```

The `type` in this example is `"session_actor"`, and three IDs come with it: `session_id` with the prefix `sesn_`, `session_thread_id` with `sthr_`, and `tool_use_id` with `sevt_`. If her version has this shape, she can read the session ID from it directly.